**An unprompted reply after `/add-dir`**

Claude may respond on its own shortly after you add a directory with `/add-dir` in Claude Code. That happens when a hook for the add failed or returned a `systemMessage`: Claude is given the message and the number of failures, and its reply is all that appears to you. The complete failure text is in the debug log. Had an SDK client added the directory with `register_repo_root`, both messages and failures would have landed solely in that log. This split between sources `slash_command` and `register_repo_root` is how `DirectoryAdded` reports results.